**Refusing to start Claude Code without fresh managed settings**

An administrator may want Claude Code to run only after it has pulled a current copy of its remote managed settings. Version 2.1.92 made that possible with a fail-closed policy: startup waits for a fresh fetch of those settings, and an unsuccessful fetch causes the CLI to quit. The policy setting that turns this on is named `forceRemoteSettingsRefresh`, and the blocking applies only when it is set.